The 2026 Agentic Coding Trends Report, a guide from Anthropic, says that engineering teams discovered AI can now handle entire implementation workflows. It names four kinds of work within those workflows: writing tests, debugging failures, generating documentation, and navigating increasingly complex codebases. The report makes this observation while describing how coding agents became production systems in 2025.